**Q: My understanding is that Claude can leave comments on Taskaid tasks and go back to fix what it wrote. Is that right?**

That's right. When the Taskaid task-management workspace is connected, Claude can add a dated comment to a task, and it can correct one of its own comments. The ability to correct is stated for comments that are Claude's own. As an example, Claude could comment on a task that a draft was sent to the editor, and the comment would be dated. If you then point out that the draft went to a different person, Claude can correct the comment that it added to that Taskaid task.